**`plugin.name` and `marketplace.name` in the plugin loaded event**

`plugin.name` and `marketplace.name` are fields of Claude Code's OpenTelemetry plugin loaded event, seen when an organization exports those events to its own backend. For the official marketplace tier, both hold the actual names. For the community and third-party tiers, both hold the literal string `third-party`. Setting `OTEL_LOG_TOOL_DETAILS=1` lifts that substitution, so the real plugin and marketplace names are reported for those two tiers as well.